A customer has just contested a card charge at Lena's online candle store. She sells through several channels and fears that such things get buried among ordinary orders.

The business-pulse skill in Anthropic's small-business plugin gathers payment and commerce data for its one-page brief. From PayPal or Square it pulls 7-day settlements, the sales trend, and failed or pending transactions. From Stripe, if connected, it pulls settlements, the sales trend, failed payments and any new disputes, and a fresh dispute goes straight to the watch list of urgent items.

Two more reads apply if the tools are connected. Shopify supplies orders, revenue, sales trend and fulfillment issues, so that a commerce business sees its actual day, and Square supplies fulfillment issues. If Lena's contested charge came through a connected Stripe account, it lands on her watch list.